Timing is awkward at a film production company. The team is decommissioning one cluster that connects Claude to its shooting schedules, while another cluster is halfway through switching certificate authorities (CAs). Copying down whatever the fingerprint command prints today could leave a gap.

Before removing an install (one cluster's or host's copy of the tunnel stack) of a Claude Enterprise MCP tunnel, you record each install's CA fingerprint. An install partway through a CA replacement needs two sources: the old CA's fingerprint from your own records, and any new one that the command prints.

Two more cases go on the list. Record a CA that is still served after a return to the old CA, and a CA still served by an install that prints nothing. Gaps matter because revoking a CA makes requests fail immediately on any install that still uses it.